# Side by side: one thinking request in the `ant` CLI and in Python

A prompt tried at the terminal often ends up in application code. Both requests below ask Claude Opus 5.6 for adaptive thinking, where Claude determines when and how much to think, with the thinking returned as a summary.

The `ant` CLI reads the request from a YAML heredoc:

```bash
ant messages create <<'YAML'
model: claude-opus-5-6
max_tokens: 16000
thinking:
  type: adaptive
  display: summarized
messages:
  - role: user
    content: Design a retry policy for a flaky payment webhook.
YAML
```

In the Python SDK, the nested `thinking:` key becomes a dictionary argument:

```python
import anthropic

client = anthropic.Anthropic()

response = client.messages.create(
    model="claude-opus-5-6",
    max_tokens=16000,
    thinking={"type": "adaptive", "display": "summarized"},
    messages=[
        {"role": "user", "content": "Design a retry policy for a flaky payment webhook."}
    ],
)

for block in response.content:
    match block.type:
        case "thinking":
            print(f"Summary: {block.thinking}")
        case "text":
            print(f"Answer: {block.text}")
```

**Why `display` is set.** The field controls what each `thinking` block returns, accepts `"summarized"` or `"omitted"`, and works with both `type: "adaptive"` and `type: "enabled"`. Its default depends on the model:

* Claude 4.6 and earlier models default to `"summarized"`.
* Claude 4.7 and later models, which include Claude Opus 5.6, and Claude Mythos Preview default to `"omitted"`, which leaves the `thinking` field empty. Such a block must still be passed back.

Without `display`, the first `case` would print an empty summary on Claude Opus 5.6.

**Why the loop matches on `type`.** A response can place `thinking` blocks ahead of its `text` blocks. Adaptive thinking can also skip thinking for a request that doesn't need it, and then no `thinking` block appears. No fixed index reliably points at the answer, so the code selects blocks by `type`.